The `/competitive-analysis` slash command in the research-agent demo of Anthropic's anthropics/claude-agent-sdk-demos repository ends with an instruction about where the finished report goes. The agent is told to save it to `files/reports/` with clear naming. The command gives one pattern as an example, with bracketed placeholders for the company and the date and a `.txt` extension:

```
competitive_analysis_[company]_[date].txt
```